No event of any type restarts a Claude Managed Agents session that paused because its list-price spend reached the cap. A retry loop that keeps posting `user.message` collects a 400 each time, and the error lists the settle events, which only resolve in-progress work. What gets the agent going again after `stop_reason: budget_reached` is an update to the session budget: a changed cap or a removed budget, after which work resumes by itself.